**Q: Our MCP working group voted to widen its scope. Can we just edit the charter now?**

The group cannot finalize that edit by itself. In the Model Context Protocol (MCP) project, a charter change follows three steps, and they are the same for working groups and interest groups. First, a Lead, a Facilitator or a Core Maintainer proposes the change. Leads run working groups and Facilitators run interest groups. Second, Core Maintainers approve it. Third, the change is recorded in the charter's Changelog. A working group's Authority and Decision Rights table, which lists the decisions it takes at each level, is changed through this same process. An amended charter still cannot override the operating rules that all MCP groups follow.